Halfway through a long database migration, a developer's coding agent needs to change models. The session began on Claude Fable 5.2, and she has written a workaround that condenses the model's earlier reasoning into notes for its successor. She is choosing between Claude Opus 5.5 and Claude Opus 5.6.

With Claude Opus 5.6, the workaround isn't needed. Thinking blocks, the parts of a response that carry the model's reasoning, can be read by Claude Opus 5.6 when they come from Claude Fable 5.2, Claude Sonnet 5.6, or Claude Mythos 5.2. Claude Opus 5.5 can't read blocks from those three models. A conversation that moves to Claude Opus 5.6 from any of them, or from Claude Opus 5.5, keeps its reasoning. The reverse doesn't hold: the API drops Claude Opus 5.6's blocks from requests to other models.